**House format and legal triggers in the pia-generation skill**

The privacy-legal plugin in Anthropic's claude-for-legal repository includes a skill, pia-generation, that drafts a Privacy Impact Assessment (PIA) for a new feature, product or processing activity. The skill draws on two kinds of authority: the team's own practice and the law that applies to the team.

The team's practice lives in a configuration file. Claude is told to open `~/.claude/plugins/config/claude-for-legal/privacy-legal/CLAUDE.md` and read the part headed `## PIA house style`. Four things are recorded there: what triggers a PIA for this team, a structure template extracted from the seed PIA, the typical depth, and who signs off. The seed PIA is an assessment the team is happy with, which the plugin reads during its first-run interview. If that structure is in the file, Claude is told to use it, so that the new assessment resembles the team's other PIAs and not a generic one.

A house trigger may not match the triggers that regulators set for a data protection impact assessment (DPIA). As the skill puts it, "some teams PIA everything, some only high-risk." Step 0, which asks whether a PIA is needed, therefore has two parts. Claude checks the house criteria, and it also researches the currently operative mandatory-assessment triggers for each regime in the team's regulatory footprint: GDPR/UK GDPR DPIA triggers, CCPA/CPRA risk-assessment triggers, other US state data-protection assessment triggers, and sectoral regimes.

That research has a standard of proof. Claude is told to cite the controlling statute, regulation or regulator guidance with pinpoint references and to confirm that it is current, because thresholds and definitions shift through new state laws, rulemaking and enforcement guidance. Where the answer is unclear, the instruction is to flag the uncertainty rather than guess.